**Checking whether a prefixed Claude ID works in your region**

Suppose your application runs in `us-east-1` and you want to know whether `us.anthropic.claude-sonnet-5-5` can be called from there on Amazon Bedrock. That string is an inference profile ID: the prefix `us`, a period, then the base ID of Claude Sonnet 5.5. Ask the AWS CLI for the profile IDs callable from that region and look for the string in the output. The command is `aws bedrock list-inference-profiles`, with your region as its argument:

```bash
aws bedrock list-inference-profiles --region us-east-1
```